Speed and reliability are the two qualities that put one grading method far ahead of the others when evaluating Claude's outputs. The limit is applicability, since many evals cannot be scored this way, and the method wins only where the eval's design makes room for it. That method is code-based grading, meaning scoring with ordinary code, and the assessment comes from "Building evals" in the Claude Cookbook, published March 3, 2024. The other common methods are human grading and model-based grading.